A school administrator is considering connecting Claude to the staff's Zoom account. She wants to know whether there is written guidance on tracking down an old meeting and then doing something useful with it.

That guidance is a guide titled "Search and Act — Zoom MCP Patterns". It belongs to the zoom-mcp skill of the partner-built Zoom plugin in Anthropic's knowledge-work-plugins repository on GitHub, at `partner-built/zoom-plugin/skills/zoom-mcp/examples/search-and-act.md`. The plugin bundles Zoom MCP servers, the connectors that supply Zoom tools, and the guide gives patterns for finding meetings and taking action using the current Zoom MCP tool surface.

She will find a pattern for searching by topic or time range, followed by three that search first and then inspect assets, inspect recording resources or create a Zoom Doc. The guide also says when a request should be handed off to the plugin's REST API skill.